**Q: If I send `speed: "fast"` to Claude Opus 5.6 somewhere that doesn't offer fast mode, it just falls back to normal speed, right?**

It doesn't. When fast mode isn't available for a Claude Opus 5.6 request, `speed: "fast"` makes the request return an error. You may be thinking of Claude Opus 4.6, which can accept that value and run at standard speed.

Check availability for your platform before you change the model ID. Claude Opus 5.6 offers fast mode on Claude Models on Google Cloud (Anthropic managed) and on Claude Models on Google Cloud (Google managed). If your code sets `speed: "fast"` today on Claude Opus 5.5, Claude Opus 5, or Claude Opus 4.6, review those requests as part of the migration.